After screening settings for a real-estate listing writer on the Claude API, a developer wants to keep the top three and delete the rest. The screening used only a subset of his eval.

A measured latency search drops only clear losers after this quick first pass. A configuration, one mix of model, effort and thinking, goes in two cases. Either it is under the quality bar by more than the margin set beforehand, or it is slower than another by more than the noise with no better quality and no lower cost. Noise is the gap between two side-by-side runs of his current setup.

Cost is handled separately. A configuration measuring above his cost limit per task by more than the noise is marked "above your cost limit" and gets no full pass.